The Claude directory submission portal is a portal that Anthropic launched so that developers can submit plugins to the Claude directory. It is open to developers on paid Claude plans. Anthropic announced it in a changelog entry titled "Submit plugins to the Claude directory with a new submission portal," which describes the portal as the new way for those developers to send in a plugin for review.